**`total_cost_usd` and subagents in the Claude Agent SDK**

`total_cost_usd` is the cost figure on a query's result message in the Claude Agent SDK, and subagent activity counts toward it. Subagents are separate agent instances, and each one makes its own API requests. Their number is not fixed in advance, because Claude decides on its own when to spawn one and how many to spawn. A subagent can also spawn subagents of its own, so a single prompt can grow into a tree of agents. This behavior is described for TypeScript SDK v0.3.219 and Python SDK v0.2.127 and later.